When folding a subagent into the main agent as a skill and tools comes up short, the skill or tool description can be tuned, and the Claude Code command for that job is `/claude-api hillclimb`. Earlier, when the baseline eval of step 1 has to be built or extended, the job goes to `/claude-api build-eval`. These hand-offs belong to Anthropic's single agent loop kit (anthropics/single-agent-loop-kit on GitHub), which relies on commands Claude Code already has and does not reimplement them.